**`mode_updated_at`**

`mode_updated_at` is a field of the Claude Code managed settings configuration that records when the organization's mode (`organization` or `rbac_groups`) last changed. Its value is a date-time string in RFC 3339 format, such as `"2019-12-27T18:11:19.117Z"`, or `null` if the mode has never changed. The Claude API returns it from `GET /v1/organizations/claude_code/managed_settings/configuration`, an endpoint of the Claude Code Managed Settings API, which is in beta and available to Claude Enterprise organizations only.